**`main()` in the TypeScript MCP tutorial client**

`main()` is the entry point of the TypeScript client in the Model Context Protocol (MCP) "Build an MCP client" tutorial. It reads the server's start command from the command line and first checks that one was given:

```typescript
if (process.argv.length < 3) {
  console.error("Usage: node build/index.js <server_command> [args...]");
  process.exitCode = 1;
  return;
}
```

With a command present, it creates an `MCPClient`, calls `await mcpClient.connectToServer(process.argv.slice(2))`, runs the interactive `chatLoop()` when an API key is set, and calls `cleanup()` in a `finally` block to close the connection.